**Pitfall: reading too much into a successful browser use request**

A first test of Claude's browser use tool is short. The developer adds one unnamed entry to the `tools` array of a Messages API request, which gives Claude tools for operating a browser that the application runs:

```json
"tools": [
  { "type": "browser_toolset_20260801" }
]
```

When the request succeeds, three wrong conclusions are tempting.

*"It went through, so the tool must be covered under HIPAA readiness."* The browser use tool is not eligible for HIPAA. The API nevertheless lets requests containing the tool proceed, so acceptance carries no information about coverage, and waiting for a rejection will not expose the gap.

*"The tool is eligible for zero data retention, so its other data statuses match."* Each status is stated independently. For `/v1/messages` with the `browser` toolset, which is the endpoint these terms apply to, zero data retention (ZDR) is eligible and HIPAA is not. Even the ZDR eligibility has a condition, since restrictions apply to Covered Models.

*"It worked on this cloud, so the same model will work on the next one."* Amazon Bedrock (bedrock-runtime), Claude Platform on AWS, and Microsoft Foundry (hosted on Azure) all mark browser use as Available through the Messages API, yet their supported models differ. A test with Claude Opus 5.6 on Claude Platform on AWS says nothing about Foundry (hosted on Azure), which doesn't list that model for the tool. Check the destination platform's own model list before moving the request.